# fakechat troubleshooting: questions and answers

fakechat is a Claude Code plugin from the `claude-plugins-official` marketplace that lets you message a Claude Code session from a browser page for testing.

**I installed it, but the server doesn't connect. Why?**
Check how the session was started. The server won't connect without the channel flag. Exit your session and launch a new one like this:

```sh
claude --channels plugin:fakechat@claude-plugins-official
```

**Which address do I open?**
Look at stderr, where the server prints its URL at startup as `fakechat: http://localhost:8787`. Setting `FAKECHAT_PORT` changes the port.

**Where did the image I sent go?**
Inbound images and files are written to `~/.claude/channels/fakechat/inbox/`. The notification carries the path.

**How does a file get from the session to the browser?**
It goes through the `reply` tool, which sends messages to the UI. Besides `text`, `reply` accepts an optional `files` input, given as an absolute path, with a stated size of 50MB. fakechat copies the outbound file to `outbox/` and serves it over HTTP.

**What is the name in square brackets under a message?**
That is an attachment. fakechat shows attachments as `[filename]` beneath the message text.

**What does `reply_to` expect?**
It expects a message ID, and it is optional.

**My conversation disappeared when I reloaded the page. Is that a bug?**
No. fakechat runs in a single browser tab, keeps no history and starts fresh on every reload. Its README describes it as a dev tool rather than a messaging bridge.